**Learning by building a document assistant**

Aisha, a freelance developer, has a client who wants a chat app where Claude can open and revise company documents. The client also wants suggestions to appear as people type, and relevant material fed into the conversation. She learns best from a working project.

The Claude Academy course "Introduction to Model Context Protocol" matches the brief. The Model Context Protocol (MCP) connects Claude to external services and data sources, and the course includes a hands-on project that implements a document management system using MCP. Learners write tools for reading and editing documents with the Python SDK, using `Field` descriptions and type hints.

The course also examines practical integration patterns, including autocomplete functionality and context injection for AI conversations. Aisha needs basic Python, async/await knowledge, familiarity with API concepts and an Anthropic API key for the chat application run in later lessons.